An indie developer wants Claude to write item descriptions for a browser game. He works in TypeScript and is looking at an empty folder, unsure which package to install or how to run a single `.ts` file.

Anthropic publishes its TypeScript SDK for the Claude API on npm as `@anthropic-ai/sdk`. These commands prepare a starter project:

```bash
mkdir claude-quickstart && cd claude-quickstart
npm init -y
npm pkg set type=module
npm install @anthropic-ai/sdk
```

After making the folder, the sequence initializes an npm project, sets the package's `type` field to `module`, and installs the SDK. His code goes in a file named `quickstart.ts`, where the package is imported with `import Anthropic from "@anthropic-ai/sdk";`. He executes the file like this:

```bash
npx tsx quickstart.ts
```

For authentication, he either sets `ANTHROPIC_API_KEY` or signs in with `ant auth login` beforehand.